**Briefing: applicant and employee information in the small-business plugin**

Anthropic's small-business plugin includes skills for hiring, among them `hiring-screener`. A shared file in the anthropics/knowledge-work-plugins repository, `small-business/shared/personal-data.md`, sets limits that matter when a skill handles resumes, identity paperwork or time-off requests.

**Sensitive personal circumstances.** A resume, a time-off request or a ticket may reveal medical, disability, leave-reason or protected-class details. The file says none of these is carried into a score, a note or any other output, and that the fair-screening rules of `hiring-screener` apply.

**Identity documents.** Government ID and passport images or numbers are on the file's list of fields never reproduced in any output. So is anything from an I-9.

**Identification numbers.** The same list includes Social Security numbers, individual tax IDs and national ID numbers. One exception is designed in, and it concerns a business: an EIN on a 1099.

**Direct requests from the owner.** An owner may still ask for one of these fields, for example a new employee's passport number. The file's instruction to Claude has two parts. Claude says that the plugin does not reproduce the field, and it directs the owner to the source system, meaning the connected system that holds the record under its own access controls. The file sets the length and tone of that reply in four words: "One line, no lecture."